Two developers each finish an eval of their Claude app with `/claude-api build-eval` and now hold a baseline score. One built it to hill-climb against, and the other built it ahead of a switch to a newer model that is still pending. Their next steps in the claude-api skill differ. The developer who wants to hill-climb runs `/claude-api hillclimb`, while the one with the model move still to make runs `/claude-api migrate`.